Marco can type `cd ~/plugins/seo-tools` in his terminal and land in the right folder. He pastes the same string into his TypeScript agent's configuration, and the marketing skills he expected never show up.

The Claude Agent SDK does not expand the tilde in a plugin's `path`. A plugin here is a local directory that extends the agent session, and `~/plugins/seo-tools` is not turned into a home-directory location. When a path doesn't exist, the SDK skips that plugin and keeps running, so the mistake is easy to miss. Marco should build the full path:

```typescript
import * as os from "node:os";
import * as path from "node:path";

const options = {
  plugins: [
    { type: "local", path: path.join(os.homedir(), "plugins", "seo-tools") }
  ]
};
```

Afterward he can look at the `plugins` list in the session's init message, the system message with subtype `init`, to confirm that it loaded.